A data engineer at a grocery delivery service is designing a warehouse table for security sign-off history from the company's Claude organization. He plans to split control names on underscores to derive categories.

The rows will come from `org_security_control_attestation_updated` activities in the Compliance API's Activity Feed, which record changes to attestations (values saved for controls on the Security posture page). On top of the standard Activity fields, this type adds five, all strings: `control`, `action`, `status`, `previous_status`, and `review_date`. Five text columns cover them. The last three can be absent, as `previous_status` and `review_date` are in this excerpt:

```json
{
  "control": "directory_sync_enabled",
  "action": "attested",
  "status": "accepted_risk"
}
```

The splitting idea should be dropped. `control` identifies the security control that the attestation applies to, for example `oauth_conditional_access`, and it is to be treated as an opaque string. He can store and compare it whole, without parsing it.